**A conversation between two engineers about a sandbox that runs no tools**

Priya and Tomás operate self-hosted sandboxes for Claude Managed Agents (beta), one per session, with the `ant` CLI worker inside each container.

**Tomás:** Every container starts and exits at once. No tool call runs, and the error names the environment key. I can pass `ANTHROPIC_ENVIRONMENT_KEY` in.

**Priya:** Leave it on the host. That key gives access to every session in the environment. A worker exits like this when it has neither a usable work item secret nor an environment key, and an outdated worker does the same.

**Tomás:** Remind me what the secret is.

**Priya:** A claimed work item can carry a `secret` field, spelled `Secret` in C# and Go. Anthropic issues it for that session, and the worker authenticates with it when it's present. The worker also can't mount memory stores without it.

**Tomás:** So I check two things?

**Priya:** Yes: the worker's version, and whether the secret reaches the sandbox as `ANTHROPIC_WORK_SECRET`. Running on only the secret takes `ant` CLI 1.32.0 or later. Our sessions use memory stores, so we need 1.33.0 or later.

**Tomás:** And if we move to an SDK worker?

**Priya:** The minimums are 1.5.0 for the Python SDK, 0.125.0 for the TypeScript SDK, and 1.72.0 for the Go SDK.

**Tomás:** To check delivery, I'll echo the secret into the launcher's log.

**Priya:** Never log it. Read the launcher and confirm that it forwards the variable, and that it forwards it only to the sandbox serving that session. The agent's commands can read the worker's environment variables, so we pass in as little as we can.